Mei, a graduate student, is building a literature-scouting agent. She wants it to open links that turn up in its searches, but not links found inside pages it has already fetched.

Her agent uses the `anthropic_beta_bedrock_agent` resource of the Anthropic Terraform provider, a Managed Agents agent on Amazon Bedrock. Under `web_fetch.url_sources`, the `server_tool_results` attribute decides which results from the `web_search` and `web_fetch` tools contribute URLs that may be fetched. Its `only.tools` list names the tools whose results contribute.

```terraform
server_tool_results = {
  only = { tools = [{ name = "web_search" }] }
}
```

The list takes between 1 and 128 entries, each with a different name, and each name must be "web_search" or "web_fetch". An empty list is rejected. If Mei later wants no tool's results to contribute, she uses the `none` option instead:

```terraform
server_tool_results = { none = {} }
```